**ctrl+x on a section in `claude agents`**

In `claude agents`, pressing ctrl+x on a section and then pressing it again removes that section's sessions. Claude Code 2.1.359 (January 5, 2027) improved the step between the two presses: it names the sessions that would lose uncommitted changes or git-ignored files. The same release updated the confirmation for removing a session so that it says when the conversation is kept.